**Q: I'm new to this and about to try the Claude Cookbook's RAG notebook. Do I only need my Anthropic key, or is there something else to sign up for?**

You need two keys. The Claude Cookbook guide "Retrieval augmented generation" (published July 2, 2024) uses an Anthropic API key to call Claude and a Voyage AI API key to generate embeddings. RAG means letting Claude draw on your own documents to answer domain-specific questions. The guide's Python setup puts both keys into environment variables:

```python
import os
os.environ["VOYAGE_API_KEY"] = "VOYAGE KEY HERE"
os.environ["ANTHROPIC_API_KEY"] = "ANTHROPIC KEY HERE"
```

Both strings on the right are placeholders. Swap `"VOYAGE KEY HERE"` for your real Voyage AI key and `"ANTHROPIC KEY HERE"` for your real Anthropic key before you run the cell.